**Limiting turns, time and tools in an eval run**

To cap how many turns a `claude plugin eval` run takes, use `max_turns`; to limit its time, use `timeout_seconds`. The tools a case may use are listed in `allowed_tools`, while `model` and `tags` set the model and label the case. A limit of ten turns with four tools looks like this:

```markdown
---
max_turns: 10
allowed_tools: [Read, Glob, Grep, Skill]
---
```

All five fields belong in the frontmatter of the Claude Code plugin eval case's `prompt.md`.